**My lambda in `autoPager().subscribe(...)` only sees items. Where would a failure show up? Using Anthropic's async Java client.**

The Anthropic Java SDK offers two routes, both starting from `pageFuture`, the `CompletableFuture<BatchListPageAsync>` returned by `client.async().messages().batches().list()`. One is to pass an `AsyncStreamResponse.Handler<>`, whose `onComplete` receives any error:

```java
pageFuture.thenAccept(page -> page.autoPager().subscribe(new AsyncStreamResponse.Handler<>() {
    @Override
    public void onNext(MessageBatch batch) {
        IO.println(batch);
    }

    @Override
    public void onComplete(Optional<Throwable> error) {
        if (error.isPresent()) {
            throw new RuntimeException(error.get());
        }
        IO.println("No more!");
    }
}));
```

The other keeps your lambda and chains futures, where a non-null `error` signals failure:

```java
pageFuture.thenAccept(page -> page.autoPager()
    .subscribe(batch -> {
        IO.println(batch);
    })
    .onCompleteFuture()
    .whenComplete((unused, error) -> {
        if (error != null) {
            throw new RuntimeException(error);
        }
        IO.println("No more!");
    }));
```